**Before I ship a config that enables fast mode, what should I verify? I'd like a short checklist.**

Verify the exact trio of model, platform and API. Fast mode, Claude's premium option for faster output, exists only on select models, and support varies by combination. For your trio, check:

1. **Listing.** Claude Fable 5.2, for instance, has fast mode in the Messages API on the Claude API but is not listed for Managed Agents.
2. **Status.** It is either available or research preview. Claude Opus 5 is in research preview and needs access through your account manager.
3. **Beta header.** `fast-mode-2026-02-01` is required for Claude Opus 5 on the Messages API.
4. **Mechanism.** Microsoft Foundry uses deployments of `-fast` models with no `speed` field, while other platforms use `speed: "fast"`.